Switching a Messages API request from one Claude model to another can change whether Claude reasons by default, which reasoning settings are allowed, and what a given setting does. A few models let reasoning be switched off, some have it off until a request enables it, and the deprecated fixed token budget, called extended thinking, belongs to earlier models. These differences all concern the `thinking` field, whose default and accepted values should be checked per model.